**Minimum settings for the egress gateway on self-hosted Claude Managed Agents?**

Set `egress.gateway_enabled: true`, then provide three required values, none of which has a default:

* `egress.gateway_key_file` (`CMA_EGRESS__GATEWAY_KEY_FILE`) points to a file containing the key that the gateway presents to the server.
* `egress.ca_cert_file` (`CMA_EGRESS__CA_CERT_FILE`) points to the PEM certificate of the certificate authority that the gateway uses.
* `egress.gateway_proxy_address` (`CMA_EGRESS__GATEWAY_PROXY_ADDRESS`) gives the `host:port` where sandboxes connect to the gateway's proxy port.

Don't confuse the last one with `egress.gateway_listen`, which is the address of the server's own listener for the gateway and defaults to `:8410`. Keep the enable flag in place, too: the server doesn't start if these settings appear without it.